**Components of a Claude Code plugin**

A Claude Code plugin is a directory that Claude Code loads as one unit, with a `plugin.json` manifest that names it. Skills are only one kind of component that it can carry. A plugin can also include agents, hooks, MCP servers, LSP servers, and user configuration. Any mix of components is allowed, and no single type is required. A plugin whose only content is one skill is a valid plugin, and its author can add the other component types later.